**What does the Deactivate button actually do to an account? (Claude for government, org admin portal)**

Selecting **Deactivate** in the **…** menu on a user's card on the **Users** page has three effects. It signs the account out everywhere, it refuses any further sign-in to the account, and it releases the seat that the account held. The refused sign-in is what separates it from **Sign out everywhere**, an action in the same menu that ends open sessions but lets an active user sign in again.

One thing survives deactivation: any admin API key the user could have seen keeps working until it is revoked. End the person's sign-in at your identity provider before you select **Deactivate**.